An IT manager remembered hearing about a browser assistant from Anthropic well before her team could all use it, and she asked why the wide release took so long. Anthropic first announced Claude in Chrome as a pilot the year before its general availability on August 26, 2026. The pilot had two purposes: testing the product, and shoring up defenses against prompt injection, meaning malicious instructions hidden in websites, emails or documents that try to trick an AI agent into acting against the user's wishes. An agent that works in a browser is vulnerable to such attacks, so Anthropic worked on its safeguards before releasing the product more widely. Anthropic said those defenses gave it the confidence to make Claude in Chrome generally available.